A head of platform at a university's IT department has three people looking after the campus help agent. The library, housing and registrar offices all want the agent to handle their questions, and she is considering hiring more staff to write everything in one place.

The `CONTRIBUTING-skills.md` template in Anthropic's single-agent-loop-kit advises against growing that group: "Keep the central team small. Its job is end-to-end quality, not writing every skill." Skills are the subject-specific pieces that the agent loads on demand.

Under the template, her three people keep the system prompt, the shared end-to-end eval that scores the whole agent, and the review of new skills, tools and evals. The library, housing and registrar teams each own their skills and the evals for them, with one named person responsible.